**Briefing for a new Owner: your part when a Claude Enterprise MCP tunnel is compromised**

You hold the Owner or Primary Owner role, so a tunnel compromise puts you on a two-person team. Your first step is archiving the tunnel, and every step that names the Owner is yours. The engineer who runs the tunnel stack starts alongside you by saving the logs, does the other steps, and runs the commands in each cluster and host. Beyond the logs, and apart from the check of each tunnel, the engineer continues only for a tunnel that is archived, so your messages matter.

Before you select anything, know that archiving cannot be undone. You add the connectors again afterward, with new URLs.

If an Owner's account is the only thing that could be compromised, don't archive yet. Check each tunnel, and archive only one with an unknown certificate or token. If none has one, tell the engineer and stop.

Otherwise, unless the tunnel is already archived:

1. Go to **Organization settings > Tunnels**.
2. Open the tunnel's three-dot menu and select **Archive**. This closes its connections.
3. Tell the engineer.

Two situations require a check of each tunnel before you go further:

* An Owner's account could be compromised as well. Secure it before the check.
* A cluster or host could be exposed, and the tunnel's page showed "Use connect tokens for this tunnel" or a **Beta token**. If that means checking a tunnel on a release before 3.0.0, your Anthropic account team must be asked for the check, and no certificate should be revoked until then.